A customer whose zero data retention (ZDR) application Anthropic hasn't approved stays on 30-day retention for every request to the models that the Claude Platform vendor's Platform Zero Data Retention terms cover. Only approved end customers (the vendor's customers) belong on ZDR. The vendor keeps the groups apart by separating traffic into two workspaces, one with 30-day retention and one with ZDR.